**`name`, `description` and `input_schema` in a Claude tool definition**

A client-side tool definition for the Claude API is an object with three keys: `name`, `description` and `input_schema`. The `input_schema` describes the arguments. It has `"type": "object"`, a `properties` map in which each parameter gets a `type` and a `description`, and a `required` list of parameter names. This Python definition is shortened to one parameter:

```python
{
    "name": "get_quote",
    "description": "Calculate the insurance quote based on user input. Returned value is per month premium.",
    "input_schema": {
        "type": "object",
        "properties": {
            "make": {"type": "string", "description": "The make of the vehicle."},
        },
        "required": ["make"],
    },
}
```